**Does the Finance Email Labeler in the Agent SDK email-agent demo use Claude to spot finance emails? I figured it was all AI.**

Not in the version marked as current. The Finance Email Labeler, an example TypeScript listener in the email-agent demo (`anthropics/claude-agent-sdk-demos`), presents two options. Option 1 uses simple keyword heuristics and is commented as the "current implementation":

```typescript
const hasFinanceKeywords = checkKeywords(email);
if (hasFinanceKeywords) {
  await context.addLabel(email.messageId, "Finance");
}
```

Option 2 is the AI-powered one. It asks a Claude subagent to analyze the email through `context.callAgent()`, and its comment says it applies "when callAgent is implemented". Read the second option as the intended AI pattern and the first as what the example identifies as its working logic.